A backend developer at a university fetched the first batch of members from his Anthropic organization and noticed a long string at the end of the response. It looks encoded, so he plans to decode it and compute the following batches himself.

That approach is unsafe. In the Claude Compliance API's List organization users endpoint, the string is the `next_page` token, and it is opaque: clients should not parse or interpret its contents, because its format may change without notice. The supported way to continue is to send the value back as the optional `page` query parameter on the next request:

```bash
curl "https://api.anthropic.com/v1/compliance/organizations/$ORG_UUID/users?page=$NEXT_PAGE" \
    -H 'anthropic-version: 2026-10-21' \
    -H "Authorization: Bearer $ANTHROPIC_COMPLIANCE_API_KEY"
```

Here `$NEXT_PAGE` holds the `next_page` value from the previous response of `GET /v1/compliance/organizations/{org_uuid}/users`.